A research team lead reviewing a draft report wants to know which visuals cannot be dropped, and whether there is working code for them. In Anthropic's anthropics/financial-services repository, the initiating-coverage skill answers this in Step 3 of Task 4 (Chart Generation), a step named "Create Mandatory Charts". It supplies Python code for the charts marked mandatory.

Revenue by product is a stacked area chart, numbered chart_03. Revenue by geography is a stacked bar chart, numbered chart_04. DCF (discounted cash flow) sensitivity is a heatmap, numbered chart_28. A valuation football field, chart_32, is also mandatory.

Each chart has its own function. The first three are `create_revenue_by_product_chart()`, `create_revenue_by_geography_chart()` and `create_dcf_sensitivity_heatmap()`, and the example code calls each one right after defining it. Task 4 must not start until Tasks 1, 2 and 3 are complete.